**True or false: five claims about configuring self-hosted Claude Managed Agents**

**"The console on your server must be switched on before use."** False. `console.serve` (`CMA_CONSOLE__SERVE`) decides whether the server serves it, and the default is `true`.

**"Turning `system_message_supported` on is a harmless experiment."** False. This `models.settings` field lets sessions on a model accept `system.message` events. If the inference provider refuses a `system`-role message on that model, each later turn of any session that received the event fails, and switching back to `false` doesn't stop those failures. Confirm provider support first.

**"`thinking_budget` accompanies one specific thinking mode."** True. A model entry's `thinking` field takes `enabled` or `adaptive`, and the server sends the `thinking_budget` token count with `thinking: enabled`.

**"`effort_supported: true` is always enough to enable effort levels."** False. A model with no built-in levels also needs `effort_levels`, chosen from `low`, `medium`, `high`, `xhigh`, and `max`. A model with no built-in default also needs `effort_default`, which must be a member of `effort_levels` and applies to sessions whose agent names no level:

```yaml
models:
  settings:
    acme-sonnet:
      fast_supported: false
      effort_supported: true
      effort_levels: [low, high]
      effort_default: low
```

**"On Kubernetes, a larger event read limit comes from the chart's memory value."** True. The event read limit is the most bytes of a thread's events that the server reads into memory. Raise the server Helm chart's `server.resources.limits.memory` above its 6 GiB default, raise `server.goMemLimit` too if you set it, and then apply the change to the release.